**How to add one instruction to every subagent in a non-interactive Claude Code run**

A subagent defined in a file gets that file's Markdown body as its system prompt, plus basic environment details like the working directory. It doesn't receive the Claude Code system prompt. For a scripted run in which all subagents should follow a shared instruction, two flags append text without any edits to the agent files.

1. Check your version. `--append-subagent-system-prompt` requires Claude Code v2.1.205 or later, and `--append-subagent-system-prompt-file` requires v2.1.261 or later.

2. Pass short text inline in non-interactive mode (`claude -p`):

```bash
claude -p --append-subagent-system-prompt "Do not rely on an earlier cd." "Review my changes"
```

3. If the text is too long for the command line, save it to a file and pass the path with the file flag instead:

```bash
claude -p --append-subagent-system-prompt-file ./subagent-rules.txt "Review my changes"
```

The text lands at the end of each subagent's system prompt, and nested subagents get it too. A forked subagent is the exception, because it reuses the conversation's own prompt.

The sample instruction reflects how subagent shells behave. Inside a subagent, a `cd` in one Bash or PowerShell tool call doesn't carry over to the next call, and it leaves the main conversation's working directory unchanged. The subagent begins in the main conversation's current directory, provided that directory is inside the session's working directories.